How two entities connect, and what a company's words and acronyms mean, each have a fixed place in a skill generated from the template of Anthropic's data-context-extractor skill (data plugin, anthropics/knowledge-work-plugins). A pair of entities is written with its relationship type and the key to join on, in the Relationships list under Entity Disambiguation. Company vocabulary goes into a three-column table of Term, Definition and Notes for context or gotchas, with an acronym row giving the full name and an explanation. That table is Business Terminology.